A teaching assistant named Mei is writing a command-line tutor that stays running while a student asks one question after another about an assignment. Her first draft pastes earlier answers into each new prompt so the agent remembers them.

The Claude Agent SDK handles a multi-turn chat inside a single process without that trick. It tracks the session, the accumulated conversation history, across calls, and Mei never touches a session ID. The mechanism depends on her language. In Python, she creates a `ClaudeSDKClient` and sends every question through that one client. In TypeScript, there is no session-holding client object, so she passes `continue: true` in the options of each `query()` call after the first, and the SDK picks up the most recent session in the current directory. Either way, each new question arrives with the earlier exchange in context.